`previous_message_not_found` reports a failed lookup. Claude API cache diagnostics stores a fingerprint of hashes and token-count estimates for each request that includes the `diagnostics` object, and this type means none exists for the supplied `previous_message_id`. It says nothing about whether the request changed. Typically the earlier request omitted `diagnostics`, came from another workspace, or was sent too long ago. Include `diagnostics` on every turn and keep consecutive turns close together in time.